Three different people at Hamid's startup have set up places for telemetry to go, and nobody remembers the whole set. As the new infrastructure owner, he wants a Go command that prints all of them and can show one by its ID.

The beta resource `client.Beta.Organization.TelemetryDestinations` in the Anthropic Go SDK has two methods for reading telemetry destinations. `List` sends GET /v1/organizations/telemetry_destinations and returns `*pagination.PageCursor[anthropic.BetaTelemetryDestination]`, a cursor-paginated page for the overview. `Get` takes a `destinationID`, sends GET /v1/organizations/telemetry_destinations/{destination_id} and returns a single `*anthropic.BetaTelemetryDestination`. A `context.Context` comes first in each call.

```go
var params anthropic.BetaOrganizationTelemetryDestinationListParams
page, err := client.Beta.Organization.TelemetryDestinations.List(ctx, params)

var query anthropic.BetaOrganizationTelemetryDestinationGetParams
dest, err := client.Beta.Organization.TelemetryDestinations.Get(ctx, destinationID, query)
```